Delinea Secret Server is the name of a plugin listed in the Claude marketplace on claude.com. The plugin lets a person work with two Delinea products from within Claude: Delinea Secret Server, which gives the plugin its name, and the Delinea Platform. Its listing groups the available work into finding and using secrets without exposing passwords, running SQL reports, and managing folders, users, groups, roles and access requests.